An operations analyst at a delivery company has watched his colleagues move their trackers and budgets into spreadsheets that Claude built for them. He works with another Claude tool and wonders whether it can see the numbers in those spreadsheets.

The spreadsheets are Claude Sheets, which Claude creates with tabs and formulas when a user asks for a tracker, budget or model in a chat. The analyst's tool is Claude Data. Anthropic's announcement of the general availability of Claude Sheets connected the two in one sentence: "Claude Data can now read data in Claude Sheets."

So the answer to his question is yes. The capability Anthropic announced is reading, which means Claude Data can read the data held in trackers and budgets kept in Claude Sheets.